**Which tab operations need a `tab_id`?**

Acting on one particular tab means identifying it, so activating a tab and closing a tab each require `tab_id` in Claude's browser use tool. Those are the jobs of `switch_tab` and `close_tab`. Opening a fresh tab, which becomes the active one, needs no input, and neither does reporting which tabs exist; `new_tab` and `list_tabs` cover those. For all four members of `browser_toolset_20260801`, a successful result leaves out text and images and consists of a single block describing the tabs, of type `browser_state`.